**Creating a Managed Agent from Claude Code: guided, from a page, or from a template**

A new Managed Agent can start from three places in Claude Code. You can be guided through creation step by step (available since before v2.1.221), point at a page that describes the agent, such as one in the Managed Agents docs (v2.1.290 or later), or pick a Console quickstart template like `deep-researcher` (also v2.1.290 or later). A single word that matches no template makes Claude show the names that are valid. One subcommand covers all three routes, `/claude-api managed-agents-onboard`:

```text
/claude-api managed-agents-onboard
/claude-api managed-agents-onboard <url>
/claude-api managed-agents-onboard <quickstart-name>
```